**Aren't dictation and voice mode in Claude two names for the same thing?**

I've been using the terms interchangeably. You talk into the phone either way, right?

**Answer:** They are different features. Dictation, in Claude for iOS and Claude for Android, converts your speech into a written prompt, and Claude replies to it in text. Voice mode is a full spoken conversation: you talk to Claude, Claude talks back, and it can use your connected tools.

Choose by the kind of exchange you want. To skip typing a long request and then read the result on screen, use dictation. To hear Claude respond aloud in a back-and-forth conversation, use voice mode.